**One field for the chat, one report for the misses**

A genealogy assistant helps people piece together a family tree over dozens of turns. The developer wants each turn to reuse what came before and wants a way to investigate when reuse fails.

Claude Platform's automatic caching handles the first goal. The request carries one top-level `cache_control` field. The cache breakpoint, which marks the end of the cached content, goes on the last cacheable block and moves forward as the conversation grows, so the app has no marker to reposition.

Cache diagnostics handles the second. A cache miss means the request did not reuse the cached prompt prefix. Cache diagnostics compares a request with the previous one and reports where the prompt prefix changed. If the assistant has been reordering the list of ancestors at the top of its prompt, that report points to the spot.